**An old teammate model setting that has no effect**

Choosing the model for teammates in Claude Code's experimental agent teams is done by naming it in the prompt that asks for them. If teammates seem to disregard a default model that you configured earlier, check whether the configuration relies on a setting that v2.1.234 removed. Claude Code pays no attention to a leftover value for that setting, whose name is `teammateDefaultModel`.